**The `ant` CLI worker as the mounter of memory stores**

The `ant` CLI, from version 1.33.0 onward, can act as the worker that materializes memory stores in a self-hosted Claude Managed Agents environment (beta). Materializing means two jobs: downloading each attached store into the sandbox and syncing the agent's changes back to the store. On cloud environments Anthropic's infrastructure does both, while on a self-hosted environment they fall to the worker that you run. The alternative to the CLI is `EnvironmentWorker`, available in the Python, TypeScript, and Go SDKs.